Trust is what clients expect from KPMG across its core business of audit, tax, and advisory, and it is what underpins confidence in the capital markets, according to KPMG US Vice Chair Todd Lohr. He called trust foundational at the firm when asked, in an interview published November 23, 2026, why KPMG chose to work with Anthropic. In his account, KPMG had been watching Anthropic closely since the company was founded, and Anthropic's mission appealed as a basis for partnership because the two organizations hold many of the same values.